**Q: Which companies does the Agent SDK workshop demo write briefings on? I've never heard of any of them. Do I need to supply my own data?**

You haven't heard of them because they are fictional, and you don't need to supply anything. The guided demo (`01-guided-demo`) in the `anthropics/agent-sdk-workshop` repository runs on mock data stored in `mock_data/*.json`, which you leave unedited. Three companies are available:

- **Tinplate Merchant Systems** is a mid-market fintech with high growth that is not yet profitable.
- **Bucklefern Commerce Holdings** is a mature public company whose growth is slowing.
- **Ironvane Freight Systems** makes supply chain software and has had a recent leadership change.

The Python agent's task is to prepare a company briefing, and `config.py` is the only file you edit.